**Claude Cowork sessions**

A Claude Cowork session is a way of working with Claude in which you describe an outcome and Claude carries out the steps needed to reach it. Those steps can include reading files, using your connectors, and creating documents. You can begin a session on claude.ai or in the Claude Desktop app. On accounts where the message box shows **Chat** and **Cowork** as separate options, the first step after opening Claude is to select **Cowork**.